An account that turns up in a custodian name search but was not confirmed by the advisor may belong to a different client. For that reason it is kept out of the household's figures and out of its documents, and it is not to be mentioned even in a note recording that it was omitted. The rule file behind this is `account-only-systems.md`, in Anthropic's Claude for Financial Advisors plugin for Claude Cowork.